**`Sent to cloud session.`**

`Sent to cloud session.` is what the Claude Code CLI prints when a follow-up message has been sent successfully to a running cloud session. The session ID and a link for viewing the session come with it. The output results from this command:

```bash
claude -p "your message" --cloud <session-id>
```

It appears for Anthropic-hosted sessions and for sessions on a self-hosted environment, a public beta on Team and Enterprise plans that runs sessions on your own hosts.